Nobody gets paged by a new monitor until it has been reviewed, because every monitor Claude creates starts out muted and waits for the user to check it in Bronto. The aim is automatic detection: a query that once uncovered a problem becomes a threshold or no-data monitor, optionally with an AI investigation prompt, that catches the problem if it recurs. This is a feature of the Bronto connector in the Claude marketplace, which links Claude to Bronto's observability data platform.